Two customers of a greeting-card service got duplicate texts, and a third got none. The service's handler sends a text only when its agent stops, working through whatever calls the stop notice lists.

The session runs on Claude Managed Agents (beta) with async tools, which let the agent continue while a tool call waits for an answer. That breaks both of the handler's assumptions. The `session.status_idle` event with a `requires_action` stop reason can arrive much later, or never, which explains the missing text. Several idle events can also list the same call, which explains the duplicates.

The handler should answer each call when its own event, such as `agent.custom_tool_use`, arrives. It sends `user.tool_confirmation` if `evaluated_permission` is `ask`, and for an allowed custom call it runs the tool and sends `user.custom_tool_result`. Keeping a set of handled event IDs ensures that each call runs only once.